**Is sorting tools necessary to keep thinking valid?**

No. One request can list `search`, `fetch` and `save`, and the next can list `save`, `search` and `fetch`, without invalidating any earlier `thinking` block on Claude Fable 5.1, as long as the three definitions are word-for-word the same. What must stay fixed is each tool's name, description and `input_schema`, along with the set of plain tools. The mechanism is the prefix check in Claude's preserved thinking, which tests for changes ahead of a replayed block and does not count reordering as one.